A code-review bot sold on annual contracts runs on Claude Opus through the Claude API. Its developer wants to pick a version that should stay available through October 2027.

Anthropic lists six Opus models as Active (fully supported and recommended), each with a tentative "not sooner than" retirement date:

- `claude-opus-5-6`: December 21, 2027
- `claude-opus-5-5`: September 22, 2027
- `claude-opus-5`: July 24, 2027
- `claude-opus-4-8`: May 28, 2027
- `claude-opus-4-7`: April 16, 2027
- `claude-opus-4-6`: February 5, 2027

Only `claude-opus-5-6` has a date later than October 2027. The other five are not scheduled to retire on their dates, which are earliest tentative points, but those dates fall before the end of his contract period. The list applies to Anthropic-operated platforms. Amazon Bedrock and Claude Models on Google Cloud (Google managed) set their own schedules.